Switching a coding agent from one Claude model to another without choosing an effort level can also change how much effort it runs at, where effort is the lever that exchanges spend for intelligence. A move from Claude Sonnet 5.5 or Claude Fable 5.1 to Claude Opus 5.5 goes from a `high` default to a `medium` one. Going from Claude Opus 5.5 to Claude Fable 5.2 on the Messages API goes back up to `high`. These are the defaults behind results on Anthropic's internal agentic-coding benchmark.